**Models keep improving, so won't reviewing their output matter less and less?**

Anthropic argued the reverse in its AI Fluency Index report of February 2026. As AI models become more capable of turning out polished-looking work, the report said, the ability to evaluate that work critically will grow more valuable, whether you do it in the conversation or by other means. The argument drew on a pattern in Claude.ai conversations from January 2026: when Claude produced artifacts such as code, documents or interactive tools, users were less likely to check facts, point out missing context or question Claude's reasoning within the chat. The report called that pattern worth attention whatever its explanation turns out to be.